`/claude-api add prompt caching to this integration` is a prompt for Claude Code that runs the Claude API skill, which ships with Claude Code. Given that single line, the skill adds prompt caching to a Claude API integration that already exists.

```text
/claude-api add prompt caching to this integration
```

This is one of two easy setup routes on Claude Platform. The other is automatic caching, a feature that decides where the cache breakpoints go so that the developer does not have to place them.